Out of curiosity, a developer at a vending-machine telemetry company resends a captured token request a few seconds later, and the server issues a second access token. The same validator also passes any JWT whose audience list merely contains the server's URL.

For workload authorization grants from Claude Managed Agents (beta, by request), the JWTs that agents exchange for access tokens, both behaviors are bugs. Three rules apply:

* **Replay:** the server checks that it hasn't already accepted a grant with the same `jti`, the grant's unique ID.
* **Audience:** `aud` must be exactly the authorization server's issuer, either as a string or as the sole item of an array, such as `["https://auth.example.com"]`.
* **Time:** the current time must fall between `nbf` and `exp`. A server that also checks `iat`, the signing time, allows a few seconds of clock skew.